**Q: Whose language server sits underneath the Kotlin LSP plugin for Claude Code? I assumed it was a community reimplementation.**

It isn't. The Kotlin LSP plugin for Claude Code is powered by JetBrains' official Kotlin Language Server, and it uses technology from IntelliJ IDEA. The JetBrains origin also shows in the setup step, because the Kotlin LSP command-line tool that the plugin needs is installed with `brew install JetBrains/utils/kotlin-lsp`. So the completion, diagnostics and refactoring that the plugin brings to Claude Code rest on the official JetBrains server and IntelliJ IDEA technology, which is how the plugin's listing in the Claude plugin marketplace describes it.